**What to install before writing an MCP App by hand**

To compile, bundle and run a TypeScript MCP App (an interactive UI over the Model Context Protocol) without an AI coding agent, a project needs build tools, installed as dev dependencies:

```bash
npm install -D typescript vite vite-plugin-singlefile @types/express @types/cors tsx
```

To register tools and resources and expose the server over HTTP with Express, it also needs the MCP packages along with `express` and `cors`:

```bash
npm install @modelcontextprotocol/ext-apps @modelcontextprotocol/server @modelcontextprotocol/node @modelcontextprotocol/express express cors
```

Together these two commands are the install-dependencies step of manual setup.